# How to prepare a prepaid amortization entry with the journal-entry skill

These steps use the journal-entry skill from Anthropic's finance plugin, published in the GitHub repository anthropics/knowledge-work-plugins.

**1. Issue the command.** The skill's usage is `/je <type> <period>`. Of the five types (`ap-accrual`, `fixed-assets`, `prepaid`, `payroll`, `revenue`), choose `prepaid`, and write the accounting period in a form such as `2024-12`, `2024-Q4` or `2024`:

```
/je prepaid 2024-Q4
```

**2. Make the data available.** With an enterprise resource planning (ERP) system or data warehouse connected, the skill tells Claude to pull the period's trial balance, the subledger detail for the relevant accounts and prior period entries of the same type, and to identify current general ledger (GL) balances for the affected accounts. Without a connection, the skill has Claude suggest connecting one, pasting trial balance data or uploading a spreadsheet. Be ready to supply the trial balance or GL balances, subledger detail or supporting schedules and, optionally, prior period entries.

**3. Follow the calculation.** A `prepaid` entry starts from the prepaid amortization schedule and works out the period's amortization item by item. The debits go to expense accounts by type, such as insurance, software or rent, and the credits go to the prepaid expense accounts.

**4. Collect the deliverables.** The skill instructs Claude to provide five things: the formatted journal entry, the supporting calculations, a comparison with the prior period entry of the same type if one is available, any items flagged for review or follow-up, and instructions for posting, either by manual entry or in an upload format for your ERP.

**5. Arrange review.** The skill calls for a qualified financial professional to review the entry before it is posted.